# Three Kinds of Fix Compared: Grant, Template and Flag Ramp

The example deploy-rollout triage reference in Anthropic's On-Call Kit (anthropics/oncall-kit) treats different fixes differently. The figures below are the kit's fictional example values.

| | Grant or config fix | Template fix | Flag ramp-down |
|---|---|---|---|
| Timing | About 30 minutes from merge | One apply cycle | A hold time per step, set in the plan |
| Sign of failure | The window is blown | The window is blown | The abort criterion is met |

**Grant, config and template fixes** have expected resolution windows. Missing the window means the hypothesis is wrong, and triage goes back to the first checks with the receiver's log ruled in.

**Template fixes** matter because deployment automation re-applies its template over anything changed by hand. A manual mitigation buys time and nothing more, so the template version is the one that counts as real.

**A flag ramp-down** is proposed as a plan for a human to execute. It must give the current and target percentages, the step size, the hold time for each step, a single metric to watch during each hold, and an abort criterion.

Claude's access to flags is read-only. The `flags` binding lets it see flag state and change history, which the reference treats as timeline events on a par with deploys, while rule 1 of the kit's CLAUDE.md keeps it from ever touching a flag. After a person performs each ramp step, the result is verified with the bounded three-check watch from triage step 9, measured against the metric the plan named.